**Typed `/claude-api latency-optimize` with nothing after it. I figured step one was a questionnaire about my app?**

It profiles first. The bare subcommand reads the code that calls the Claude API and any timing logs, then works out what users wait for and where the time goes. It returns with its findings and two or three fitting changes, each with its risks and what measuring it would take. Those changes are described, not made. Timing them means billed API calls, so the reply ends by stating the expected cost and asking for your approval before spending anything. If no code in the project calls the Claude API, it says so and asks which code you mean.